When a web-purchased Claude Pro, Max, or Ultra account already holds a credit, such as excess value left from a mid-cycle plan change, that credit goes towards paying an invoice. It may cover some of the invoice or all of it. Nothing extra is being charged and no discount is being given on that invoice; existing credit is being spent. The invoice records this on a line labeled "Applied balance."